# Incident review: an automation job could not update its GitHub issuer

**What happened.** A team manages Workload Identity Federation (WIF) for Claude Platform from an automated job. The job authenticates with a federated token, meaning a token minted through a federation rule that acts as a service account. One run tried to update the organization's single GitHub Actions federation issuer through the Admin API and could not.

**Cause.** That issuer backed two kinds of rule: the deploy rules, scoped `workspace:developer`, and the bootstrap rule, scoped `org:admin`, which gives the job its own access. An OAuth caller cannot update an issuer once it backs any rule whose `oauth_scope` is something other than `workspace:developer` or `workspace:inference`. A `workspace:manage_tunnels` rule would have had the same effect.

**Why the job could not repair itself**

- Editing the bootstrap rule was out of reach. OAuth-authenticated callers can create or modify rules with only those two workspace scopes, and anything else has to be done in the Claude Console.
- Building a replacement admin identity was also out of reach. A rule with `oauth_scope: org:admin` must target a service account whose `organization_role` is `admin`, and a federated token cannot set that role on a new or existing account, including one that already holds it. Setting it takes an interactive token, obtained from a person's own login, or the Console.
- Changing who holds the admin role was not an option either, because federated tokens cannot invite, change, or remove organization admins.

**Action.** An administrator will give the bootstrap rule a dedicated issuer, working in the Console for the rule change. The issuer behind the workspace-scoped deploy rules then stays updatable through the API.